**Why a computer-use agent's cache can miss on every turn**

A cache miss on every turn can come from the way old screenshots are removed. Prompt caching pays off only when the start of a request matches the previous call byte for byte. A sliding window over images breaks that match, because after N images have been exceeded each new turn swaps another image for placeholder text. The computer-use-best-practices README in Anthropic's claude-quickstarts repository calls this the naive way to bound screenshot history: "keep the last N images, replace older ones with a placeholder".